The Zoom plugin's iOS troubleshooting guide, part of its Video SDK skill in Anthropic's knowledge-work-plugins GitHub repository, has an entry headed "Media controls appear stuck". It directs the developer of a Zoom Video SDK iOS app to verify two things in the app's behavior: the sequencing of delegate callbacks and the app's state transitions. The entry then turns to permissions and says to confirm that the prompts for camera and microphone access were accepted.